Returning to a protocol project after a week away, a consultant wants to learn how far the drafting got without rereading every file. The clinical trial protocol skill in Anthropic's life-sciences repository on GitHub keeps that record in `waypoints/02_protocol_metadata.json`, which Step 4 tells Claude to update after writing the operations file, `waypoints/04_protocol_operations.md`.

The update has five parts. Claude is to set `step_4_status` to "completed" and add sections 9, 10, 11 and 12 to the `sections_completed` array. It is also to change `protocol_status` to "sections_complete", add a `waypoint_files` object that tracks all the protocol section files, and update the notes.

```json
{
  "protocol_status": "sections_complete",
  "step_4_status": "completed"
}
```

If the consultant sees these values, Step 4 is finished and the final concatenation is still pending in Step 5.